**Chatty one, sorry: my recipe app has a settings toggle for language, and people flip it whenever they like. How do I get that choice to Claude?**

Interpolate it into the system prompt, meaning you insert the selected language into the text of the `system` parameter when you build each Messages API request. Avoid leaving Claude to infer the choice from what the user types. In Python with Claude Opus 5.6:

```python
language = "Korean"  # value from the settings toggle

message = client.messages.create(
    model="claude-opus-5-6",
    max_tokens=1024,
    system=f"Always respond in {language}, regardless of the language the user writes in.",
    messages=[{"role": "user", "content": "How long should I boil an egg?"}],
)
```

Here `client` is `anthropic.Anthropic()`. The user typed English but picked Korean, and only the system prompt carries that choice.